**Q: I expected `data` in the Claude Enterprise usage report to be a flat list of usage records, but I can't find token counts on its items. What am I missing?**

One level of nesting. In the response from the Claude API's `GET /v1/organizations/analytics/usage_report`, each item in `data` is a time bucket with three fields: `starting_at` (inclusive), `ending_at` (exclusive) and `results`. The usage rows, with their token counts, sit inside the `results` array.

That array is empty when the bucket has no data. Otherwise it holds one combined row if you omit `group_by[]`, or one row per group, up to the top 100 groups. This legacy report needs a Claude Enterprise plan and a `read:analytics` key; use `GET /v1/organizations/analytics/usage` for new integrations.